The output template of the `/onboarding` skill, in Anthropic's HR plugin (`human-resources`) in the GitHub repository anthropics/knowledge-work-plugins, leaves slots for a new hire's goals at three milestones. The 30-day section has three slots, each marked `[Goal aligned to role]`, while the 60-day and 90-day sections have two each. The template also includes a table that records every tool, its access level and whether access has been requested:

```markdown
### Tools Access Needed
| Tool | Access Level | Requested |
|---|---|---|
| [Tool] | [Level] | [ ] |
```